**Briefing: finishing a Zoom MCP setup after authorization**

*Subject.* The Zoom plugin is a partner-built Claude plugin in Anthropic's knowledge-work-plugins repository. Its OAuth setup guide for the Zoom MCP server covers what remains once a user has authorized the Zoom app and obtained tokens: account settings, token delivery and a tool check.

*Account settings.* In the Zoom web portal, the path is Admin → Account Management → Account Settings → AI Companion. Two features are enabled there, Smart Recording and Meeting Summary. According to the guide, useful semantic meeting search, meeting assets and transcript-rich recording content all have these two AI Companion features as prerequisites.

*Limit of those settings.* Enabling them is no substitute for the MCP OAuth scopes, the granular permissions configured on the Zoom app. The guide describes their effect as bearing on whether useful recap and transcript content exists for MCP retrieval.

*Token delivery.* The plugin's bundled connectors take their tokens from exported environment variables: `export ZOOM_MCP_ACCESS_TOKEN="YOUR_ACCESS_TOKEN"` for the main Zoom MCP connector, and `export ZOOM_DOCS_MCP_ACCESS_TOKEN="YOUR_DOCS_ACCESS_TOKEN"` for the dedicated Zoom Docs MCP connector. A restart of Claude Code, or re-enabling the plugin, follows so that the bundled MCP server comes back up with the token.

*Expected tools.* The guide lists what the client should be able to see.

| Server | Tools to confirm |
|---|---|
| Main Zoom MCP | `recordings_list`, `search_meetings`, `get_meeting_assets`, `get_recording_resource` |
| Dedicated Zoom Docs | `create_file_with_content`, `get_file_content` |